**Q: MCP server needs URL mode, client never declared it. What do I return?**

Return a `MissingRequiredClientCapabilityError`. In the Model Context Protocol (MCP), elicitation lets a server request information from the user, and it has two modes: form mode, which collects structured data through the client, and URL mode, which sends the user to a URL. Clients declare the modes they support in the `elicitation` capability of each request, and servers must not use any other mode.

This declaration covers form mode only:

```json
"io.modelcontextprotocol/clientCapabilities": {
  "elicitation": {}
}
```

A client that supports both modes declares `{ "form": {}, "url": {} }`. Whichever mode your server needs, form or URL, an undeclared mode calls for the same error.